**Interrupts, lost connections and non-streaming fallbacks**

Suppose you interrupt a turn while Claude is writing, or the connection drops, or the request falls back to non-streaming mode. For an app that reads partial message events from the Claude Agent SDK, in Python or TypeScript, each of these situations can halt the events before the current message is finished. All three are causes of what is called a cut-off stream. Handlers should be ready for `content_block_stop` or `message_delta` to be missing on such a message, while `message_stop` still comes on Claude Code v2.1.290 and later.